A developer who submits a Message Batch to the Claude API and then changes their mind has until processing ends to act. As long as the batch has not finished processing, cancellation is allowed, whether the decision comes early or late in the run. The call that does this in the Message Batches API is Cancel a Message Batch, sent as `POST /v1/messages/batches/{message_batch_id}/cancel` with the batch's ID in the path.